When Claude is added to a channel shared with another organization and can't confirm that a full member of your organization did the adding, the channel can be set up in Claude Tag with the guest policy `restrict` stored on it. Claude being off there doesn't prevent the setup, and neither does Claude Tag read-only mode. This case concerns Slack Connect channels. Only Claude Enterprise organizations have the Claude Tag API, which is in beta.